**Q: Before I roll `/claude-api latency-optimize` out to my team, can someone list what it will always enforce?**

The claude-api skill's latency workflow has six fixed ground rules, which hold however you work:

1. A win needs the project's eval plus a measurement on your workload.
2. Timings are compared within one run.
3. "Can't tell" and "no changes recommended" are reported when true.
4. Spending and committing each need their own yes.
5. Changeable facts come from a page fetched in the session.
6. Seconds, quality and cost are reported together.

The rest is your call: which changes to examine, how deep to go, how often to check in, what form the answer takes and when to stop. The work fits how your project already tests and measures.